**Q: Some sites I want to allow have accented or non-Latin characters in their names. I put Unicode domains in my Messages API filters without trouble, so I assume a Managed Agents config takes them too?**

That assumption doesn't hold. In Claude Managed Agents (beta), the domains in `allowed_domains` and `blocked_domains` must be ASCII. These are the lists on the agent toolset that control which hosts the `web_search` and `web_fetch` tools can or cannot reach.

Your Messages API experience is accurate for that API: it accepts Unicode entries, although it recommends against them. Managed Agents turns that into a firm rule. Before copying a domain list from a Messages API request to an agent toolset, check every entry for non-ASCII characters.